**Q: Our organization is standalone, with no parent. Should an audit key be able to read Safety Notices?**

If you mean a key with the `read:org_audit` scope on Claude Platform, no. Where the beta Safety Cases API is available, such keys can read Safety Cases and Safety Notices only if their organization has a parent organization. Even then, a `read:org_audit` key reads only its own organization's Safety Cases and Safety Notices.

For a standalone organization, use a Console Admin API key created while the Safety Cases API is available to you. It automatically gets `read:compliance_review_cases`, the scope that lists and reads both Safety Cases and Safety Notices.